A PHP admin panel for a handmade-goods marketplace groups agent activity by timestamp, guessing which helper belongs to the listing cleanup and which to the photo audit. Claude Managed Agents (beta) supplies exact keys. Each workflow run, one execution of a program the agent wrote to run many agents, stamps its threads with its ID. In PHP the field is `workflowRunID`; it is `workflow_run_id` in the API, `workflowRunId` in Java, and `WorkflowRunID` in C# and Go. It appears on the thread and on the `session.thread_created` event announcing it, and it is `null` for threads outside any run.

Within one group, names won't separate the rows, because threads of a run can have the same `agent_name` (`agentName` in PHP). The panel should key each row on `session_thread_id`, spelled `sessionThreadID` in PHP.